Consulting documentation and running simulations are each covered by a pair of tools when a developer integrates with the Airwallex Platform using Claude. Documentation is handled by `search_public_docs` together with `read_integration_best_practices`, while `simulate_create_deposit` and `simulate_transfer_result` serve for simulation. All four come from Airwallex Developer, a Model Context Protocol (MCP) server listed in the Claude marketplace.